**Writing a pre-flight check for effort values in Python**

A team that lets operators edit Claude API settings in a config file wants mistakes caught before a request is sent. The setting under scrutiny is effort, which controls how many tokens Claude spends on a response. Their helper targets Claude Sonnet 5.5, which supports all five levels:

```python
LEVELS = {"low", "medium", "high", "xhigh", "max"}

def effort_config(level):
    if level == "adaptive":
        raise ValueError("adaptive is a thinking mode, not an effort level")
    if level not in LEVELS:
        raise ValueError("choose an explicit effort level")
    return {"effort": level}
```

The returned dictionary is passed as `output_config` to `client.messages.create`.

The first check separates two controls. `thinking` determines whether thinking blocks precede the answer, and `adaptive` is one of its modes. `effort` concerns the work invested in the entire response.

The second check rejects an empty value by team policy. The Messages API would accept a request with no effort and apply the model's default. If the same config were reused in Managed Agents, a default would apply there too, and for some models it is a different one.

A third check, on the model name, is still to be written. On the Claude API, both the Messages API and Managed Agents allow effort for these models:

* Opus: 5.6, 5.5, 5, 4.8, 4.7, 4.6, 4.5
* Sonnet: 5.6, 5.5, 5, 4.6
* Fable: 5.2, 5.1, 5
* Mythos: 5.2, 5.1, 5, Preview
* Haiku: 5.5 only

Other platforms publish separate lists, so this one should gate Claude API traffic alone.